An `ant` CLI profile can serve as the credential for Rust code that calls Claude, and so can Workload Identity Federation or an API key. The same Rust library reaches beyond the Claude API to Claude Models on Google Cloud (Anthropic managed and Google managed), Amazon Bedrock, Microsoft Foundry, and Claude Platform on AWS. All of this belongs to the Claude Rust SDK, whose public beta began on December 16, 2026.